Claude Tag, Claude working in Slack with its own accounts in a team's tools, acts through service accounts that the organization provisions. Because of that, whatever it does through a connection is written to that tool's own audit log under the service account, the same way any user's actions are. The exception is work done with a member's personal connectors, which is recorded under that member's name instead of Claude Tag's account.